**`max_tokens` as the hard cap on thinking and text**

`max_tokens` is the Claude API's hard limit on output. Thinking and text draw on it together, and Claude writes nothing beyond the value. Two details affect how the limit is read. In a tool loop, every request carries its own `max_tokens`, so the cap isn't a total for the loop. With server tools, one request can call the model more than once, and its `usage.output_tokens` may then be higher than the value that was set.